Lena maintains her team's internal help notes for Claude Code. One colleague pastes in "Remote Control is not yet enabled for your account", another reports "Remote Control isn't enabled for this account", and she wonders whether to write one entry or two.

The wording changed between versions. Before Claude Code v2.1.239, the message that now reads "Remote Control isn't enabled for this account" read "Remote Control is not yet enabled for your account". It means that the Remote Control availability check for the signed-in account came back off, usually because cached entitlements are out of date after a plan change. The advice is to run `claude auth logout`, then `claude auth login`, and to update an old Claude Code version. Lena should note one exception: on versions before 2.1.154, the older wording also appears when an environment variable that turns off feature-flag evaluation is set.